**Keeping a mod's toast on screen**

Four seconds is how long a toast from a Claude Code mod stays visible by default. A different duration comes from passing `{ timeoutMs }`. Under the classic renderer, an earlier toast isn't sure to get its full time: when the same mod sends a newer one, it can replace the one on display or the one waiting its turn. The mods API method with this behavior is `$.ui.toast`.